Round 0 of the example `/claude-api hillclimb` status table is the baseline, the unmodified Claude-powered app measured against the eval. Its values are 0.62 on test, 0.60 on train, 19.8 s/turn, 480 output tokens, 3.1 tool calls and $2.60 per run. Rows for later rounds print out toks, tool calls and `$/run` together with a ratio to these baseline values. Round 1's output-token cell, for instance, reads `492 (1.0×)`.